**`thenApply`, `thenApplyAsync` and stream handlers: who runs what**

`thenApply` callbacks on an Anthropic Java SDK future normally run on the client's completion executor, the executor that starts async requests and processes their responses. There are three exceptions:

- A callback attached after the future has already completed runs on the thread that attaches it.
- `thenApplyAsync`, and any other method with the `Async` suffix, does not use the completion executor.
- Handlers for async streams run on the `streamHandlerExecutor`.